**Writing a mock stream for unit tests. What sequence should I fake for one Bash call from Claude's code execution tool?**

Reproduce four stages, as seen on the Claude API with `"stream": true`. First comes a `content_block_start` holding a `server_tool_use` block named `bash_code_execution`. Then `content_block_delta` events carry the input, and a pause follows while the command runs. Last, a `content_block_start` at the next index holds the result, whose `tool_use_id` matches the call's ID.

```sse
event: content_block_start
data: {"type": "content_block_start", "index": 1, "content_block": {"type": "server_tool_use", "id": "srvtoolu_xyz789", "name": "bash_code_execution"}}

event: content_block_delta
data: {"type": "content_block_delta", "index": 1, "delta": {"type": "input_json_delta", "partial_json": "{\"command\": \"python analyze.py\"}"}}

// Pause while the command runs

event: content_block_start
data: {"type": "content_block_start", "index": 2, "content_block": {"type": "bash_code_execution_tool_result", "tool_use_id": "srvtoolu_xyz789", "content": {"type": "bash_code_execution_result", "stdout": "   A  B  C\n0  1  2  3\n1  4  5  6", "stderr": "", "return_code": 0, "content": []}}}
```

The final block includes `stdout`, `stderr`, `return_code` and `content` all at once.